**Q: Doesn't turning on the HIPAA configuration cap how long Claude Code keeps session data on a developer's laptop?**

It doesn't. Local retention is controlled by the Claude Code setting `cleanupPeriodDays`, and the HIPAA configuration (an organization setting on Claude Enterprise plans) puts no limit on it. A developer can raise the number in their own settings.

To control it, set `cleanupPeriodDays` in managed settings to the number of days that your records policy lets a computer keep session data. Anthropic's sample uses 30:

```json
{
  "cleanupPeriodDays": 30
}
```

When the key is in managed settings, Claude Code ignores the developer's value, and every computer deletes old session data after the same number of days. The 30 is only a starting point, and your organization decides the figure its environment needs.